Seed documents are the existing company papers that a user shares during the setup interview of the ai-governance-legal plugin in Anthropic's claude-for-legal repository. Three of them feed specific skills. The AI policy feeds /policy-monitor drift detection, which looks for practice running ahead of written policy. The prior impact assessment becomes the template for /aia-generation, where AIA stands for AI impact assessment. The vendor agreements become the starting playbook for /vendor-ai-review.